Halfway through writing an instruction, a backend developer named Osei wants to name a command but has forgotten its exact spelling. His routine is to cut the draft, look the name up from an empty prompt, and paste the draft back.

Claude Code completes command names partway through a prompt, so the draft can stay where it is. After a space, he types `/` and the first letters of the name:

```
run the tests, then /com
```

If no letters come to mind, pressing `Tab` on a bare mid-prompt `/` lists every command. That works in both renderers, fullscreen and classic.

One limit applies: Claude Code runs a command itself only when the command starts the message. A name completed in the middle of Osei's sentence isn't run that way, so to have Claude Code run the command, he puts it first.